Before a weekend tournament, a youth soccer coach needs permission slips signed by several parents. A few days later he will want to know who has finished and who has not, and he may remember only a parent's name or email address.

With the DocuSeal plugin for Claude, documents can be sent to multiple signers via email, so the slip can go to all the parents who need to sign it. Afterward, the plugin can search submissions, both signed and pending, in three ways: by submitter name, by email or by template. Looking up a name or email address finds one parent's submission, while searching by template finds the submissions for the permission slip itself. The plugin's tools, as shown in its Claude marketplace listing, include `send_documents` and `search_documents`.